Midway through a long task, an agent running on `claude-sonnet-5` may need to hand the work to `claude-opus-5-6`. On a Claude API message thread (beta), where the server holds the conversation and later turns carry only new messages, the continue request has no way to make that switch, because `model` is a fixed field. The same limit applies to the system prompt, the tool list and every other create-only or fixed field. The agent sends its full copy of the conversation, with the new values, in a request marked `"thread": {"type": "create"}`.